Adding project rules to a `REVIEW.md` file adjusts what Claude Code's reviews follow, but sometimes you want to swap out the whole `/code-review` command. Its bundled instructions can't be edited on disk. Instead, write a skill of your own, either for the project or as a personal skill, and give it the same name as the command: `code-review`.